"Why this value and not another?" is a question worth putting to each hard-coded setting in the scripts of an Agent Skill, a bundle of instructions and code for Claude. An effective Skill has an answer every time, because all of its values are justified. Any value left without a reason should be justified or removed before the Skill is shared. Anthropic's pre-sharing checklist calls these unjustified values "voodoo constants."